**Q: Months ago I customized `x-server-mounts` in the Compose file for self-hosted Claude Managed Agents. Does mounting the agent identity signing key affect that?**

Yes. After the edit, the `cma-server` service no longer reads that list, so your changes must be repeated in its own `volumes:` block. The full sequence for giving the server the key that signs agent tokens:

1. If the archive has a `compose` directory, run `mv agent-identity compose/agent-identity`.
2. In `docker-compose.yml`, delete the `cma-server` service's `volumes: *server_mounts` line and uncomment the `volumes:` block below it.
3. Make your `x-server-mounts` changes in that block too.
4. In the directory that holds `agent-identity`, run `sudo chown -R root:root agent-identity`. Skip this step on Docker Desktop for macOS or rootless Docker.